**The list of tasks**

The list of tasks is one of two ways that Claude reads a user's other sessions in Claude Desktop on third-party (3P), alongside the search. Claude can use it only in a task. It finds tasks and runs of scheduled tasks, but not chats or archived sessions, and it doesn't keep projects apart. With Unified Claude, conversations that start from the home screen are usually tasks.